**Question:** My ticket says "create an Analytics API key" for our Claude Enterprise organization. Is that some special type of key, separate from admin keys?

**Answer:** It's an alternate name, and the key itself is an Enterprise Admin API key, the credential that programs use to manage and report on a Claude Enterprise organization. The name depends on the scopes (permissions) that the key holds:

* A key whose only scope is `read:analytics` is also called an Analytics API key.
* A key that holds nothing but Compliance API scopes is also called a Compliance Access Key.

For your ticket, create an Enterprise Admin API key in claude.ai and select only `read:analytics`. The organization must have access to the Claude Enterprise Analytics API first, and a primary owner has to create the key.